**Confirming that a directory's hooks were skipped**

A file that either shows up or doesn't can prove whether an Agent SDK session ran a working directory's hooks. The file comes from a `SessionStart` hook placed in a test directory's `.claude/settings.json`, with `cwd` set to that directory. When the session has no `settingSources` option, the hook runs and the file is written. Its absence on a run with `settingSources: ["user"]`, or `setting_sources=["user"]` in Python, confirms the skip.